A staff engineer at an appliance maker has a homegrown test runner she likes, and one of the agents in her system is a shipping agent operated by an outside company. She worried that an automated cleanup would replace the first and tamper with the second.

Anthropic's single-agent-loop skill, in the single-agent-loop-kit repository, tells Claude to use what the team already has: their evals, their runner and their idioms, with no framework brought in. It also says to leave alone what the team does not own, so an agent run by another company or behind another team's endpoint gets flagged and is not edited.

For the verdicts Claude gives on each subagent, every one cites evidence, either a file and line or a number from the traces. When something is inferred, Claude says so.